Outside processing, in the cost buildup of the `quote-build` skill from Anthropic's Claude for Manufacturing plugin, means heat treat, plating or coating done by a vendor. The line cites the vendor price and its date, and it notes the lead time the work adds. The skill gives a reason for tracking lead time here: outside processing is frequently the constraint on the promised date rather than the machining.